Menu updates at a restaurant chain go through an assistant that pushes new prices to every till. The developer's loop exits on the first idle event, so it stops reading while the push is still running and the agent's final word is never shown.

In Claude Managed Agents (beta, header `managed-agents-2026-04-01`), idle doesn't always mean finished. A `session.status_idle` event whose `stop_reason.type` is `requires_action` means that a call waits on the client and the turn isn't over, so the client keeps reading. A simple client for async tools (custom tools run in the background) stops at any other stop reason or at `session.status_terminated`. In Python:

```python
for event in stream:
    match event.type:
        case "session.status_idle":
            if event.stop_reason.type != "requires_action":
                print(f"Session idle: {event.stop_reason.type}")
                break
        case "session.status_terminated":
            break
```

An output of `Session idle: end_turn` shows that the turn is over.